Before recommending a new connection to his team, a lab operations manager wants a plain list of what Claude could actually do with the team's pathology images once it is linked up. Can it only look things up, or can it also add something to an image?

The Concentriq LS plugin's listing in the Claude marketplace answers this. According to the listing, connecting Claude to Concentriq LS lets it do four things. Claude can search repositories, folders, and cases. It can view images. It can create annotations. It can also read AI analysis results. The manager's answer is therefore that the plugin goes beyond lookup, because creating annotations is among the listed abilities. The listing adds that Claude only works with images the user already has access to.